**Decision Guide: Dreaming, Outcomes, or Multiagent Orchestration in Claude Managed Agents**

**If agents repeat mistakes across sessions, consider dreaming.** This scheduled process reviews past sessions and curates agent memory. Anthropic says it surfaces what one agent can't see alone: recurring mistakes, workflows that agents converge on, and preferences a team shares. It also restructures memory to keep it high-signal as it evolves, which Anthropic describes as especially useful for long-running work and multiagent orchestration.

**If you can describe what good work looks like, consider outcomes.** You write a rubric, and the agent checks itself against that bar and self-corrects with no human reviewing each attempt. A structural framework, a presentation standard, or a set of requirements can each serve as the bar. Anthropic points to tasks that demand attention to detail and exhaustive coverage as a particular fit, and says subjective quality works too, for instance whether copy matches a brand voice or a design follows visual guidelines.

**If the job is too much for one agent to do well, consider multiagent orchestration.** A lead agent divides the work and assigns each piece to a specialist with its own model, prompt, and tools. In Anthropic's example of an investigation, subagents fan out through deploy history, error logs, metrics, and support tickets. Netflix's platform team uses orchestration in an agent that processes logs from hundreds of builds across different sources. Changes there affect thousands of applications, so the agent analyzes batches in parallel to find issues recurring across many of them and surfaces only the patterns worth acting on.

**Check availability.** As of May 19, 2026, outcomes, multiagent orchestration, and memory were in public beta. Dreaming was in research preview on the Claude Platform and required an access request.